**Q: So agents in a Claude Code plugin only run when I explicitly call them, yes? I've been assuming nothing happens unless I ask.**

Manual invocation is one of two routes. According to Anthropic's plugin-structure skill, from the plugin-dev plugin in anthropics/claude-plugins-official, users can invoke a plugin's agents manually, or Claude Code selects them automatically based on task context. Agents are the subagent definitions stored as Markdown files in the plugin's `agents/` directory. An agent such as the one in `code-reviewer.md`, a file name from the skill's example, can be called by the user or chosen by Claude Code from the context of the task.